# How Carvana Set Up Release Checks with Claude Tag

These steps retrace what the customer verification team at Carvana, the online car retailer, did with Claude Tag, an Anthropic-hosted AI that works in Slack, as described in Anthropic's case study.

1. **Use the channel that already exists.** The team wired Claude Tag into the Slack channel where software releases and errors were already landing. For tailoring at this level, Claude Tag offers bundles: packaged sets of instructions, tools, and access scoped to one team's use case and dropped into a single channel. Alex Devkar, Carvana's SVP of Engineering and Analytics, was sold on the product by that feature, and he also valued having hosting, authentication, and infrastructure handled by Anthropic.

2. **Pick a baseline.** Every release is measured against the hour before it shipped.

3. **Decide what to compare.** The check covers errors, warnings, and log volume, and it runs automatically with no one asking.

4. **Keep the logic in version control.** The comparison lives as a skill in the team's own repo, next to the runbooks and the notes for each alert. Knowledge that once sat with a couple of senior engineers is now versioned and applied the same at 3 a.m. as at noon.

5. **Let gaps in the logs become fixes.** One weekend a strange deployment came through that the existing logs could not explain. Claude Tag opened a pull request adding better logging to the system it was watching.

A related Carvana practice runs on a schedule instead of a release. Some teams have Claude Tag check hourly for failing pipelines and stale feature flags and start the fixes, an approach Devkar said costs less than continuous monitoring.